Verifying the signature yourself, the Sign in with Claude (beta) approach for apps with no library to select the key, has six steps:

1. Fetch the keys from the discovery document's `jwks_uri`.
2. Reject the ID token if its header `alg` differs from the app's **ID token signing algorithm** in the Claude Console. During an algorithm switch, allow ES256 and RS256.
3. Choose the key matching the header's `kid` and `alg`.
4. With no match, fetch the keys again.
5. If nothing matches still, reject the token.
6. Check the signature with that key, using a cryptography library.